**Q: Growth-pulse skill, Anthropic Small Business plugin: which metrics go in "The numbers"?**

Five lines: Revenue, Leads, Win rate, Ad return and Sentiment. The skill's output template lays them out like this:

```
**Revenue** — <value>, <delta> · <channel breakdown in one line>
**Leads** — <count>, <delta> · <top source>
**Win rate** — <percent>, <delta>
**Ad return** — <multiple> on <spend> · <cost per lead, with trend>
**Sentiment** — <score>, <delta> · <dispute or churn signal>
```

The delta is the change in the figure; the template's made-up July example compares against June. Revenue adds a one-line channel breakdown, Leads names the top source, Ad return gives a multiple on spend plus cost per lead and its trend, and Sentiment carries a dispute or churn signal.